Priya manages software purchasing at a logistics firm. Her renewal spreadsheet has two rows for Claude Enterprise, one for Standard seats and one for Premium seats, and she is trying to work out how many of each to budget for next year.

That split is going away. Anthropic is retiring the Standard and Premium seat types for Claude Enterprise and replacing both with one seat type, called the Claude Enterprise seat. Usage under the new structure is billed at API sticker price, which makes it a consumption model.

Priya can collapse the two rows into one for Claude Enterprise seats and plan for usage billed at API sticker price. She doesn't need to sort employees into a Standard group and a Premium group for the forecast, because neither seat type remains after the migration.